`provider_config` is a read-only attribute of the `anthropic_beta_external_storage` data source in the Anthropic Terraform provider, with nested `aws` and `gcp` attributes:

```
provider_config.aws.account_id
provider_config.aws.bucket_name
provider_config.aws.region
provider_config.gcp.bucket_name
provider_config.gcp.project_number
provider_config.gcp.region
```

The `account_id` is the 12-digit ID of the AWS account that owns the bucket, and `project_number` is the number of the Google Cloud project that holds it. Bucket names omit `s3://` on AWS and `gs://` on Google Cloud.